Three developers join Noor's team next week. She wants Claude Code to guide them through the repository on a model she chooses, without each of them approving every search by hand.

An Agent Skill can do this, configured through the frontmatter, the YAML block at the top of its SKILL.md file. Each field sits on its own line between two `---` lines:

```yaml
---
name: codebase-onboarding
description: Helps new developers understand the system works.
allowed-tools: Read, Grep, Glob, Bash
model: sonnet
---
```

The `name` and `description` are required. The optional `allowed-tools` line lets Claude use those four tools without asking permission while the skill is active, and other tools still go through normal permission settings. The optional `model` line specifies the Claude model for the skill. Noor should note that `Bash` alone pre-approves shell commands in general.